**How does an MCP client know what inputs a tool takes, and which ones it can skip?**

It reads the tool's `inputSchema`. Each tool that a Model Context Protocol (MCP) server returns from `tools/list` includes this field, a JSON Schema defining the input parameters the tool expects. The schema makes type validation possible and documents which parameters are required and which are optional. Here is the schema of an example tool named `weather_current`:

```json
{
  "type": "object",
  "properties": {
    "location": {
      "type": "string",
      "description": "City name, address, or coordinates (latitude,longitude)"
    },
    "units": {
      "type": "string",
      "enum": ["metric", "imperial", "kelvin"],
      "description": "Temperature units to use in response",
      "default": "metric"
    }
  },
  "required": ["location"]
}
```

Only `location` is mandatory. The `units` parameter may be omitted, in which case it defaults to `metric`.